A hotel group's engineer has been eyeballing container logs to decide when the old connection for a housekeeping assistant can be shut off. She would like the check and the shutdown tied together.

When a connect token is replaced on a Docker Compose install of a Claude Enterprise MCP tunnel, one command removes the old tunnel client only if the new one has authenticated. `OLD` and `NEW` hold the two container IDs, set earlier in the same shell:

```bash
sleep 5; docker logs "${NEW:?}" 2>&1 | grep "at capacity" ||
  { docker logs "$NEW" 2>&1 | grep "relay authenticated" && docker stop "$OLD" && docker rm "$OLD"; }
```

The output decides the next move:

- `relay authenticated`: carry on.
- No output: run it once more.
- No output again, or `at capacity`: remove the second tunnel client by reading the cause with `docker logs "$NEW"` and running `docker rm -f "$NEW"`. The old client keeps serving meanwhile.